**Minimal Python to kick off memory cleanup from two sessions?**

In Claude Managed Agents, that job is a dream: it reads a memory store and past session transcripts, then produces a reorganized store. Dreams are in research preview on the Claude API. Start one with `client.beta.dreams.create()`:

```python
dream = client.beta.dreams.create(
    inputs=[
        {"type": "memory_store", "memory_store_id": store_id},
        {"type": "sessions", "session_ids": [session_a, session_b]},
    ],
    model="claude-opus-5-6",
)
print(dream.id)  # drm_01...
```

The `inputs` list holds two entries, each labeled by its `type`: one names the store through `memory_store_id`, and the other lists transcripts through `session_ids`. The `model` argument picks the model that runs the pipeline. This version leaves out `instructions`, an optional string for steering the result, which you can add as a third argument.